Having typed a new homepage and two new callback addresses, the engineer of a farm-equipment manual search tool clicks **Save changes** and gets a dialog box in place of a confirmation. The app is live on Linked billing, the Claude Platform OAuth beta feature that bills requests to customers' linked organizations.

Nothing is stored yet. For a live app, edits to the name or homepage (**Appearance** tab) or redirect URIs (**Settings** tab) pass through this Claude Console dialog first.

If it shows **Prove your domain**, she handles the named domains one by one: add the DNS TXT record, click **Check**, wait for **Proven**, then click **Next domain** or **Continue**. The last button, **Save and send**, stores the change and submits it for review together. From then until Anthropic approves, only test users can make new connections. With invoiced billing, no change starts a review.